**Q: As an IT admin, how can I make sure a Claude Code plugin is on for everyone, or banned for everyone, without developers undoing it in their own config?**

Put the plugin's `enabledPlugins` entry in Claude Code managed settings. That source has the highest precedence and reaches every user the policy covers. A value of `true` force-enables the plugin, and `false` blocks it:

```json
{
  "enabledPlugins": {
    "<plugin-id-to-force-on>": true,
    "<plugin-id-to-block>": false
  }
}
```

No other source overrides either value. That includes a developer's `~/.claude/settings.json`, the project's `.claude/settings.json`, `.claude/settings.local.json`, a `--settings` value at launch, and settings in an `--add-dir` directory.